**`product_surface` on a Compliance API local session**

`product_surface` names the product that a local session ran in, as reported by the Claude Compliance API. Its values include `cowork` for Cowork in Claude Desktop on the user's machine, `claude_code` for Claude Code, `claude_science` for Claude Science, and `claude_in_chrome` for the built-in chat of the Claude in Chrome browser extension. Further values cover Claude for Microsoft 365 and the Claude add-ins for Google Docs, Google Sheets and Google Slides.

```json
"product_surface": "cowork"
```